**Cheapest orchestrator for Claude Sonnet 5.5 subagents that doesn't lose score?**

Claude Opus 5.5, going by Anthropic's internal defect-search benchmark on Claude Managed Agents (about 22 million tokens in 201 parts, October and November 2026). Each orchestrator ran at `high` and handed the parts to Claude Sonnet 5.5 subagents:

- Claude Opus 5.5: mean F1 0.831, $139 USD per run
- Claude Fable 5.2 (run before its release): 0.833, $165 USD
- Claude Fable 5.1: 0.825, $172 USD

Neither Claude Fable orchestrator's score differed measurably from that of Claude Opus 5.5. The pairing also undercut Claude Opus 5.5 working alone. It cost 31% less than `medium` for about the same score, and 41% less than `high` for 1.9 points less.